Someone new to an incident channel may not know how to read Claude's diagnosis, challenge it, or silence a routine, so the weekly handoff message ends by directing them to `ONBOARD.md`, next to the Full doc link. Earlier in the message come an Exec summary giving counts of incidents and pages and any systemic issue in a single clause, followed by On-call health, Intake health, Watch this week and Start here. The longer document is attached or linked. This layout is the template in the `handoff` skill of Anthropic's On-Call Kit (anthropics/oncall-kit).